**Our prompt templates live on an MCP server. What could fail when I convert one?**

*Hey folks, another team curates prompts on a Model Context Protocol (MCP) server, and my TypeScript service runs them through Claude. What's the conversion step, and should I wrap it in a try/catch?*

The step is `mcpMessages()`, a beta helper in the Anthropic TypeScript SDK (`@anthropic-ai/sdk/helpers/beta/mcp`). Give it the `messages` returned by `getPrompt()`, and its output becomes the `messages` parameter of `anthropic.beta.messages.create()`:

```typescript
const { messages } = await mcpClient.getPrompt({ name: "my-prompt" });
const response = await anthropic.beta.messages.create({
  model: "claude-opus-5-6",
  max_tokens: 1024,
  messages: mcpMessages(messages)
});
```

A try/catch makes sense, since someone else controls the prompts. `mcpMessages()` throws `UnsupportedMCPValueError` when a prompt holds a value that the Claude API doesn't support, for example a resource link or an unsupported MIME type.